**Comparison: What Otter Does for Individuals, Sales Teams and Whole Organizations**

Anthropic's case study on Otter, an AI Meeting Assistant that uses Claude, describes benefits at three levels. The quotations are from Richard Tasker, Otter's Director of Product Management.

| Level | What Otter does | Reported benefit |
|---|---|---|
| Individuals (product managers, researchers, consultants) | Surfaces insights from information-dense meetings through natural language queries | Less time on information retrieval and meeting follow-up |
| Sales teams | Analyzes sales calls automatically according to established methodologies and syncs insights to CRMs (customer relationship management systems) such as Salesforce and HubSpot | Revenue teams stay aligned without manual documentation |
| Organization | Is accessible across departments, with competitive pricing that enables company-wide deployment | Information silos break down |

For individuals, Tasker pointed to an avoided meeting: "You don't have to have that next meeting to recap what you discussed last time." He called the sales automation "a huge time saver."

The organizational level depends on price. Specialized tools, the case study notes, are limited to specific teams by cost constraints, whereas Otter can be given to everyone. Tasker said, "The value is in having everybody using the same AI meeting note taker regardless of which virtual meeting platform is used," which he tied to smoother information exchange and handoffs between teams.

The case study sums this up by calling Otter a living knowledge hub for an organization's meetings, one that continuously captures context across teams and syncs real-time conversation insights to key business systems.